**How long has a session been blocked on you?**

The time at the right edge of a row in Claude Code's research-preview agent view won't tell you how long a background session has needed your input, because that age is measured from the session's start. For the wait itself, select the row in `claude agents` and press `Space` to bring up the peek panel. The duration you want is on its own line there, written in the form `waiting 3m`.